# Worked example: what the daily summary says about 12 unread emails

The `daily_summary` listener is a TypeScript example in the email-agent demo of Anthropic's claude-agent-sdk-demos repository. A listener is an event-triggered script, and this one turns unread mail into a single notification. Suppose the inbox holds 12 unread emails.

**Fetching.** The handler imports `EmailAPI` from `"../../email-api"` and queries the mailbox directly with Gmail search syntax:

```typescript
const api = new EmailAPI();
const unread = await api.searchEmails({
  gmailQuery: "is:unread",
  limit: 100
});
```

All 12 come back, because the limit is 100. A larger backlog would be cut off at that number.

**Sorting.** One email comes from boss@company.com and another has "ASAP" in its subject. The urgent filter lowercases the subject before looking for "urgent" or "asap" and also matches that sender, so two emails are urgent. Four others have "newsletter" or "noreply" in the sender or "unsubscribe" in the subject, so they count as newsletters. Three emails have `hasAttachments` set. The regular count is 12 − 2 − 4 = 6, and attachments play no part in that subtraction.

**Composing.** The message begins with the total, and each category with at least one email adds a line:

```
☀️ Good morning! You have 12 unread emails
• 2 urgent 🚨
• 6 regular 📬
• 3 with attachments 📎
• 4 newsletters 📰
```

**Sending.** The lines are collected in an array named `parts` and joined:

```typescript
await context.notify(parts.join(""), {
  priority: urgent.length > 0 ? "high" : "normal"
});
```

Two urgent emails make this notification high priority. On a morning with no urgent mail, the urgent line would be omitted and the priority would be `"normal"`.